"The HIPAA configuration," as the term is used in Anthropic's Business Associate Agreement (BAA) coverage rules for Claude Enterprise, is a configuration that the organization's Primary Owner applies to Claude Code (local mode) and Cowork (local mode). It is a different thing from enabling HIPAA for the organization. The Primary Owner applies it as its own step, so an organization can have HIPAA enabled while the HIPAA configuration is still unapplied.